**How much to review when Claude is new to a Slack channel**

At the start, review all of it. A team that has just begun working with Claude in a channel should look at every result. After several tasks have been examined and found sound, two things can loosen: Claude can close more threads by itself, and it can settle more questions without coming back to ask. The expansion follows verified output. For Claude Tag users, this gradual widening is called calibrating over time.